**Letter to a new teammate: how we authenticate to Claude Platform on AWS**

Hi Arjun,

You'll notice that our code reaches Claude Platform on AWS, the Anthropic-run Claude platform billed through AWS, in two different ways. The platform supports exactly these two, and here is how we split them.

Our deployed services sign requests with AWS IAM and Signature Version 4, known as SigV4. It is the primary method and the enterprise-native one, so it plugs into the IAM roles, policies and auditing we already run. Our one-off scripts and laptop experiments use an API key, since simpler integrations like those are what keys are meant for. Switching between the methods leaves the base URL and the request format untouched.

For a script, set `ANTHROPIC_AWS_API_KEY` or hand the key to the client at creation. Python calls that option `api_key`. TypeScript and PHP write `apiKey`, Go writes `APIKey`, Java uses `.apiKey()`, C# has `AwsClientOptions.ApiKey`, and Rust has `Auth::ApiKey`.

When you ask for access, request these IAM actions:

1. `aws-external-anthropic:CreateInference` on the workspace you'll call
2. `sts:GetWebIdentityToken`
3. `sts:TagGetWebIdentityToken`
4. `aws-external-anthropic:CallWithBearerToken`, only if you'll authenticate with an API key

The first three apply to every principal, whether it signs with SigV4 or uses a key. A role that works today with SigV4 therefore needs the fourth action added before its owner can move to a key.

See you Monday,
Mei